**Which learning material should you build first?**

The learning-materials exercise in Lesson 4 of Claude Academy's AI Fluency for Educators course asks you to create one or more of four materials. Choosing is a matter of Delegation, which the course describes as understanding what materials you need and why, using your problem awareness and platform understanding. Each material needs its own delegation strategy, although all share three stages: setting up the task, creating and refining, and a final check.

**You need to present a topic.** Choose the lecture slide deck.

**Students need help reviewing.** Choose the study/revision guide. Tell the AI how your students typically study, which aids have worked well or poorly, and whether the guide is for independent study or guided review. Then identify the key concepts together, write self-check questions at varying difficulty, ask the AI to anticipate common misconceptions, and connect the material to other course topics.

**You want an activity that reinforces a topic during class.** Choose the interactive in-class exercise. The AI needs your classroom setup, typical class size, available time and learning goals. You then work through logistics such as forming groups and sharing results, have the AI help anticipate student responses, and write clear instructions, timing and facilitation notes.

**You want to assess understanding.** Choose the knowledge check quiz. Say whether it is formative or summative, then develop 5-10 questions of varying difficulty that mix multiple choice, short answer and application types. Tie each question to specific objectives, and verify every answer yourself before using it.